Recording a session to the cloud, transcribing it live and posting a chat message each take one awaited call in the Zoom Video SDK for Web, made on the matching feature client from the main client. Cloud recording uses `startCloudRecording()` on the client from `getRecordingClient()`. Live transcription uses `startLiveTranscription()` on the one from `getLiveTranscriptionClient()`. A message goes out through `send()` on the one from `getChatClient()`.

```javascript
await recordingClient.startCloudRecording();
await transcriptionClient.startLiveTranscription();
await chatClient.send('Hello!');
```